Two jobs share one codebase at a board-game café: a live rules assistant that the owner wants to watch closely, and a throwaway script that brainstorms event names and only clutters the monitoring output. The developer has been commenting setup lines in and out depending on which job is running.

One constructor option in the Anthropic TypeScript SDK covers both needs. `openTelemetry` controls OpenTelemetry tracing, which records SDK calls as spans (timed records of operations). It accepts two kinds of value: an object that configures tracing, or `false`, which gives a client with tracing off.

```typescript
const client = new Anthropic({
  openTelemetry: { tracerProvider: provider, traces: { contentMode: "content" } },
});
const quietClient = new Anthropic({ openTelemetry: false });
```

`provider` is an OpenTelemetry tracer provider created earlier. The rules assistant calls Claude through `client`, and the brainstorming script uses `quietClient`.